Real users will not repeat the throwaway text that fills the user turn of a Claude API warm-up call, so the cache must not be keyed to it. That text may be any non-whitespace string; prefill reads it and no answer is generated. Marking it for caching, or relying on top-level automatic caching, ties the entry to the placeholder. In a `max_tokens: 0` pre-warm, put `cache_control` on the final block that real requests also contain: the system prompt or tool definitions.